**Log in first, then ask for the metrics**

Signing into each analytics tool in Chrome comes before any request for numbers. A person who wants weekly active users from Amplitude and onboarding conversion from Mixpanel logs into both services, and only then describes the metrics to collect. The order matters for Claude in Chrome, the browser extension offered on paid plans, since the user's sessions are what carry Claude to the dashboards and reports it has to read.